**Q: I set `paths` on a Claude Code skill and it never activates. What directory are those patterns compared against?**

Normally it's your primary working directory. Make sure that the `paths` patterns are written relative to it, and that the files Claude reads, edits, or writes lie inside it.

In three situations you should check against Claude's current directory instead:

- A subagent started by the Agent tool or by a workflow is working on the files.
- You're not inside a Git repository.
- Claude ran `cd` into a directory that you added outside the primary one, or into a nested repository or worktree.

Work out which case applies before rewriting the patterns.